Attention's listing in the Claude marketplace ends its description with a statement of what the connector is for: "Turn every customer conversation into structured data, coaching opportunities, and closed deals without leaving Claude." The sentence names three outcomes and says that the user reaches them while staying in Claude. It is the listing's own claim for the Attention connector, which gives Claude users a way to search, analyze and act on sales conversations.